After cloning Anthropic's claude-cookbooks repository, a graduate student wants to follow the lesson on turning text into linked facts and then check the results against known correct answers. She isn't sure which file teaches the method and which ones do the grading.

The Knowledge Graph Construction with Claude guide separates these jobs inside `capabilities/knowledge_graph`:

- `guide.ipynb` is the main tutorial notebook.
- `data/` holds gold-standard triples for evaluation. These are reference facts in three parts, such as two entities and the relation between them.
- `evaluation/` holds precision/recall scoring scripts. Precision measures how much of the output is correct, and recall measures how much of the reference was found.

She begins with `guide.ipynb` for the tutorial. When she is ready to score results, she reads `evaluation/README.md`, which contains the evaluation instructions.